Eight categories cover what a person may ask for in a data subject request. Six carry no regulation label: getting a copy of their data (access), having inaccurate data corrected (rectification), having it erased under the "right to be forgotten", restricting processing, receiving it in a structured, machine-readable format (portability), and objecting to processing. The other two are tied to named laws: opting out of sale/sharing (CCPA/CPRA) and limiting use of sensitive personal information (CPRA). This list belongs to the compliance-check skill in Anthropic's Legal Productivity Plugin.